# How to make a first call to Claude Opus 5.6 on Amazon Bedrock

These steps apply to Bedrock's `bedrock-runtime` endpoint, which serves the `InvokeModel` and `Converse` APIs.

**1. Request model access.** In the AWS Console, open Bedrock > Model Access and request access to Anthropic models. Availability of those models varies by AWS region, so check AWS's documentation on model availability by region for the region you plan to use.

**2. Settle data retention.** Claude Opus 5.6 is one of the Covered Models, a group that requires 30-day data retention unless you qualify for zero data retention. Until Anthropic or AWS confirms your account for zero data retention, the model runs only in a Bedrock retention mode that keeps prompts and responses, for example `aws_review`. An unconfirmed account with retention switched off has its requests to this model rejected. To enable 30-day retention, find the model's card among AWS's Anthropic model cards and follow the instructions on it.

**3. Build the model identifier.** Bedrock expects an inference profile ID, made by joining a prefix and the base model ID with a period. The prefix tells AWS where to route the request through cross-region inference (CRIS). With the `global` prefix, Claude Opus 5.6 is `global.anthropic.claude-opus-5-6`.

**4. Send the request.** This cURL command signs the call with your AWS credentials:

```bash
eval "$(aws configure export-credentials --format env)"

curl https://bedrock-runtime.us-west-2.amazonaws.com/model/global.anthropic.claude-opus-5-6/invoke \
  --aws-sigv4 "aws:amz:us-west-2:bedrock" \
  -u "$AWS_ACCESS_KEY_ID:$AWS_SECRET_ACCESS_KEY" \
  -H "x-amz-security-token: $AWS_SESSION_TOKEN" \
  -H "content-type: application/json" \
  -d '{
    "anthropic_version": "bedrock-2023-05-31",
    "max_tokens": 1024,
    "messages": [{"role": "user", "content": "Hello, world"}]
  }'
```